Right after an engineering manager's IT team enrolled the group's computers for the first time, two complaints came in. Windows users could not start sessions in their Linux subsystem, and Mac users saw shell commands fail to reach the network.

Both were known effects of a first device profile as of Claude Desktop v5.11492.0 (2026-11-12). A computer's first profile blocked WSL sessions until `disableWslSessions` was set to `false` machine-wide. Where settings had been made in Setup, the profile also cut off network access for Code's shell commands on macOS and Linux until `coworkEgressAllowedHosts` was set.

Placement of the second key mattered. Some profiles, such as one holding only `deploymentLogo`, left the Setup settings in place. In that case `coworkEgressAllowedHosts` belonged in Setup, because putting it in the profile would have replaced those settings.